Event attendances, events, group types, memberships and search are the five subjects that appear in the names of one family of church-data tools for Claude. The exact identifiers are `groups_search`, `groups_memberships`, `groups_group_types`, `groups_events` and `groups_event_attendances`. Together they form the complete set of groups tools in the Claude marketplace's Planning Center listing.